**Agent is on Claude Sonnet 5.6. If I swap the advisor to `claude-opus-4-8`, do I get readable advice?**

That pairing is not valid. In Claude Managed Agents (beta), a client can read advice only from a plaintext advisor such as `claude-opus-4-8`, and that advisor is allowed only when the agent's own model is `claude-opus-4-8` or below. These agent models pair exclusively with redacted advisors, whose advice the agent reads server-side while the client sees `[{"type": "redacted"}]`:

- Claude Opus 5 and later
- Claude Sonnet 5.5 and later
- Claude Fable 5.1 and Claude Fable 5.2
- Claude Mythos 5.1 and Claude Mythos 5.2

Claude Sonnet 5.6 belongs to the second group, so client-readable advice is not available for your agent.